Who may set up an organization's own key for encrypting certain data that Claude stores depends on the product. Holding `roles/claude.admin`, the Claude Admin role, qualifies a person on Claude Models on Google Cloud (Anthropic managed). Either the Owner or the Primary Owner role is enough on Claude Enterprise. An Organization Admin does the work on Claude Platform, while on Claude Platform on AWS the role is named Admin. These are the roles for setting up customer-managed encryption keys (CMEK).